**After a page load, what line shows up for Claude? Our staging links have a login baked into them, if that changes anything.**

Your driver's `navigate` member returns a `BetaBrowserNavigateResult`, and the browser toolset (beta, Python and TypeScript SDKs) presents it to Claude as:

```
Navigated to {url} — {title} (HTTP {status})
```

The embedded login does change things. The SDK doesn't parse the URL that `navigate` returns, so a username or password inside it reaches Claude as your driver wrote it. The same is true for the path of a `file:` URL and the contents of a `data:` URL. The SDK's only edits are replacing control characters with spaces, trimming the ends, and cutting the URL at 4,096 characters.